Which check runs first when a platform that serves Claude decides whether a new customer is eligible for Enterprise Frontier Safeguards (EFS)? The answer depends on whether Anthropic has approved the platform's own criteria in writing. If it has, the customer is measured against those criteria first, with the criteria, date and result put on record. A customer who doesn't meet the written criteria gets a further check against Anthropic's eligibility list.